A marketing coordinator with no programming background has just installed a web data tool for Claude and does not know what to type.

With the Nimble plugin, she asks Claude in ordinary language, and there are four kinds of request. To fetch or scrape a webpage, she can write "scrape the product listings from this URL". To search the web, an example is "search for recent funding rounds in AI startups". To discover URLs on a site, she can ask "map all blog post URLs on example.com". When she needs the same extraction again and again, she can ask for a reusable extractor with a request such as "build an agent to extract job listings from LinkedIn".